AppTweak API is a plugin listed in the Claude marketplace and made by AppTweak. It does two things for the person using it: it lets them explore the documentation for the AppTweak API, and it lets them execute API requests. Both happen from within their coding agent. The marketplace listing offers the plugin through an "Add to Claude" button.